Choosing suitable workstreams that contain no protected health information (PHI), having experts review the work, and validating it automatically were the grounds on which one healthcare automation company felt comfortable deploying Claude Tag in Slack. The company is Medallion, which handles provider credentialing, licensing, and payer enrollment. These three factors are attributed to its CTO, Armaan Sarkar, in "How healthcare organizations use Claude Tag," which Anthropic dated September 14, 2026.